Some claude.ai projects aren't open to everyone in the organization, and their names don't show up in the spend export. An administrator who chooses Export CSV on the spend by project or tag page, for example to find IDs for the project tag endpoints (beta), sees the words "Private project" where such a project's name would be.